"The AI investment firm", a guide from Anthropic, names four main use cases in its chapter on middle-office risk management. The first is drafting daily risk commentary, and the second is investigating limit breaches. Designing and testing new stress scenarios is the third. The fourth combines two tasks under one heading: validating models and monitoring counterparties.